A ski resort hires forty seasonal phone agents each November and lets them go in April. Its systems administrator wants to add and remove them from Zoom Contact Center in bulk instead of one at a time.

The classic OAuth scope `contact_center_user:write:admin`, "View and manage all contact center user's details", covers this, as listed in the Zoom plugin's `classic-scopes.md` in the `anthropics/knowledge-work-plugins` repository. For profiles, it covers Create, Update and Delete a user's profile, along with Batch create user profiles, Batch update user profiles and Batch delete user profiles. For status, it covers Update a user's status and Batch update user status. It also covers Assign inbox access users, Unassign inbox access users and Command control of a user. The administrator's script would run Batch create user profiles in November and Batch delete user profiles in April, both under this one scope.